**Q: My understanding is that Zendesk MCP Bridge lets me see a bulk ticket cleanup before anything gets applied. Is that right?**

Yes. The Claude marketplace listing for the Zendesk MCP Bridge plugin says that users can "preview bulk maintenance before applying it." The listing describes two related capabilities with similar qualifiers. Replies and internal notes are drafted "for approval", and changes to tickets are described as "controlled ticket updates". So a support agent working in Claude can prepare a reply or an internal note for approval, update a ticket in a controlled way, and look over a bulk change before it takes effect. These actions use the agent's existing Zendesk account and permissions.